**Q: Reminder to a good payer: one payment link, keep it brief, skip the terms. Correct?**

Yes, that matches the gentle-reminder example in the invoice-chase skill, part of Anthropic's Small Business plugin. Among the reasons it gives for why its sample email to a good-paying customer works are a single call to action, meaning the one thing the reader is asked to do, which here is one payment link, and brevity. In the example's words: "Short. No lecture, no policy statement." The sample email bears this out, since its only link is "[Pay Invoice #1042 — USD 1,200]" and its body runs to a few sentences.